A newly hired product manager has three worries in her first week: a backlog of industry newsletters, an introduction to write to her colleagues, and a calendar full of meetings she doesn't yet understand.

The Claude marketplace listing for Superhuman Mail, an email and calendar plugin for Gmail and Outlook, gives example requests that match all three. For summarizing emails, it shows "every morning, summarize all tech newsletters I received this week". For drafting emails in the user's voice and tone, it shows "draft an email introducing myself to the new team". For preparing for the day, it shows "what do I need to prepare for tomorrow's meetings?" Each example is an ordinary sentence addressed to Claude, so she can begin with these wordings once she has added the plugin from its listing page.